**Whose numbers are these, and at what prices?**

A developer at a furniture retailer is drafting a spending proposal for a shopping assistant built on the Claude API. Her manager asks who produced the savings figures she quoted and whether they reflect today's prices.

The figures come from Anthropic's guide to optimizing for cost and intelligence on Claude Platform, and its benchmark references answer both questions. Except where a reference says otherwise, the measurements are Anthropic-internal runs of the benchmarks. Unless noted, costs are in USD at the list prices in effect when each benchmark ran.

In the proposal, she should label the figures as Anthropic's own measurements and check each reference for an exception or a pricing note. She should also record the run date, since a cost follows the list prices of that time unless the reference notes something different.